**When Claude Code waits for `Enter` despite automatic sending**

Claude Code voice dictation normally has two ways to send a transcript of three or more words without `Enter`. One is the second tap in tap mode, and the other is releasing the key in hold mode with `"autoSubmit": true` in the `voice` settings object. On v2.1.333 or later, there is a case where neither one submits, and the dictated text is only inserted until the user presses `Enter`. That case is shell mode.